**Q: My prompts to Claude have gotten really long because I paste in a ton of data, and the answers seem muddled. Is there an easy fix?**

Try adding XML tags. Once a prompt carries a lot of content, Claude can sometimes have difficulty working out which pieces of text go together and what each section is meant to represent. An XML tag is a named opening and closing marker, such as `<sales_records>` and `</sales_records>`, placed around a block of text. Tags are a simple means of giving a prompt structure and clarity. They are especially helpful when you interpolate data, meaning your template inserts a large amount of outside content, like records or documents, into the prompt text before it goes to Claude.